Two scopes, `write:members` and `write:rbac_groups`, are needed together when a Claude Enterprise organization invites someone with the `managed` role through the Claude API. Holding `write:members` alone does not cover that case. The only other role a Claude Enterprise organization accepts on an invite is `user`. Both values are passed in the `role` body parameter of Create Invite, the beta endpoint at `POST /v1/organizations/invites`.